**How to triage high CPU use in a Zoom Meeting SDK web app**

These steps follow the web performance reference in the Zoom plugin for Claude, found at `partner-built/zoom-plugin` in Anthropic's knowledge-work-plugins repository on GitHub.

1. **Describe the integration before changing anything.** Record whether the app uses Client View or Component View. Note the expected number of participants and whether gallery view is a requirement. List the devices that must run the meeting, such as low-end laptops, thin clients or mobile browsers.

2. **Verify SharedArrayBuffer / cross-origin isolation where it is needed.** The reference counts this among its general performance levers and says to make sure it is configured when required. Details are in the file `sharedarraybuffer-gallery-view.md`.

3. **Watch the meeting container for constant re-rendering.** The container is the part of the page that holds the meeting. The cause that the reference names is React state loops around the Zoom root, so confirm that none is present.

4. **Inspect global CSS resets.** Look for resets that affect layout and trigger expensive reflows, meaning that the browser has to recalculate the page layout.

5. **Lighten the load on weak hardware.** If the devices listed in step 1 include constrained machines, cut UI overlays that are not needed and stay away from heavy background effects. The reference attaches this recommendation specifically to constrained machines.